To slip one unlisted field into a request, the developer of a crossword-clue generator has been patching the `anthropic` gem's source after each install. The Anthropic Ruby SDK has a supported route for undocumented parameters: `extra_query`, `extra_body` and `extra_headers`, placed under `request_options:`. They add a query parameter, a body parameter and a header respectively.

```ruby
anthropic = Anthropic::Client.new
value = "example"
anthropic.messages.create(
  max_tokens: 1024,
  messages: [{role: "user", content: "Write a clue for OTTER"}],
  model: :"claude-opus-5-6",
  request_options: {
    extra_query: {my_query_parameter: value},
    extra_body: {my_body_parameter: value},
    extra_headers: {"my-header": value}
  }
)
```

One hazard comes with them. An `extra_` value overrides a documented parameter that has the same name. For security reasons, only trusted input data should go into these hashes, so anything typed by a puzzle solver stays out of them.